**Questions and answers: the Function Health listing for Claude**

*Where is the Function Health listing found?*
It is on the Claude marketplace, at claude.com/marketplace/plugins/function, where an "Add to Claude" button appears under the name Function Health.

*How does the listing summarize itself?*
The summary line is "Lab test insights, health answers, nutrition plans."

*Who is it for, and what can they do?*
The listing speaks of Function members. According to it, members can view lab test results securely, put questions about health, and receive nutrition plans.

*Which tools does it name?*
Three entries appear under the heading "Tools." The first is Health Summary, the second is Biomarkers, and the third is Health Action Plan / Meal Plan. That last entry is a single item with a slash in its name. The listing gives the names of the tools without a separate description for each one.

*Which parts of health does Function test?*
The listing's own sentence is: "Test your heart, hormones, thyroid, liver, kidneys, toxins, nutrients, inflammation, autoimmunity, immunity and more." That sentence names ten areas, and it lists autoimmunity and immunity as separate items.

*Are those ten areas the full range?*
The closing words "and more" indicate that, by the listing's account, Function's lab tests reach beyond the ten areas it names.